Cortellis is a plugin listed in the Claude marketplace, where it carries the "Anthropic verified" label. It is the Cortellis Regulatory Intelligence MCP server, made by Clarivate. MCP stands for Model Context Protocol, and the server's subject is global drug regulatory data and intelligence. The listing is at claude.com/marketplace/plugins/cortellis.